To produce a weekly esports recap, a developer has hand-written a coordinator script. It launches one worker for match statistics and another for player quotes, then passes the draft to a third for a second opinion. The glue code keeps growing.

Claude Managed Agents has a place for this kind of arrangement on the agent object, the persisted configuration created with `POST /v1/agents`. The optional `multiagent` field is a top-level object that configures three things: subagents, dynamic workflows and the advisor. An agent that works alone simply omits it.

If he also sets a session budget, a spending cap on one session, all threads share that single budget and there are no per-thread caps. Creating a budgeted session returns a 400 when the agent or any roster agent, including the advisor's model, uses a model without a list price.